Annika, counsel at a machinery maker, needs to keep track of every AI system in the business under the EU AI Act. For some systems the company plays one part and for others a different part, and her spreadsheet keeps mixing them up.

The `ai-governance-legal` plugin in Anthropic's claude-for-legal repository has a command that manages an EU AI Act per-system inventory:

```
/ai-governance-legal:ai-inventory [list | add | edit | classify | show]
```

It takes five subcommands: list, add, edit, classify and show. For each system, the inventory tracks a risk tier and a role. The roles are provider, deployer, importer, distributor, authorized rep and product manufacturer. Because role and tier are tracked per system, each of Annika's entries carries its own pair. As with all of the plugin's output, a lawyer reviews the result.